**Renting a cloud browser instead of running one**

Beatriz has no wish to operate browser containers for her insurance-quote agent, so she points her driver at a provider's hosted browser. She wonders which safeguards remain hers and why her local upload folder is not visible there.

With a hosted browser behind the Anthropic Python SDK's browser toolset (`browser_toolset_20260801`), egress rules (limits on outbound traffic) and isolation are the provider's. A request that her driver's interception misses can reach whatever the provider's network can reach.

Uploads change too. A hosted browser cannot mount her upload roots, the folders that `file_upload` may read from, and `BetaLocalFilePolicy` judges paths on the machine that runs the SDK. Beatriz has two choices: refuse path uploads and use `document_ids`, or check paths where the browser runs. The `url_policy` and `confirm` options and request interception are still hers to supply.